With a personal or service account key scoped to the whole organization, the credential doesn't determine which Claude API workspace the Anthropic Terraform provider uses. The provider block's `workspace_id` does. The same argument otherwise serves as a safety stop, halting the provider if the credential acts in a workspace other than the one named. That's why it belongs in the configuration that manages resources inside a workspace Terraform created earlier.